The `output_format` parameter of `client.messages.parse()` in the Claude API's Python SDK accepts a Pydantic model class. Passing one requests structured outputs, meaning that Claude's response follows the schema the class describes. The call also takes `model`, `max_tokens` and `messages`:

```python
from pydantic import BaseModel

client = Anthropic()


class Classification(BaseModel):
    category: str
    confidence: float
    tags: list[str]
    sentiment: str


feedback_text = "Setup took five minutes and support was friendly."
response = client.messages.parse(
    model="claude-opus-5-6",
    max_tokens=1024,
    output_format=Classification,
    messages=[{"role": "user", "content": f"Classify this feedback: {feedback_text}"}],
)
```

This request asks `claude-opus-5-6` to classify one comment, with `max_tokens` set to 1024.